**List Bundle Targets (Claude Tag, beta organization API)**

List Bundle Targets returns the Slack channels and Slack workspaces that a Claude Tag Bundle is attached to.

```
GET /v1/organizations/claude_tag/bundles/{bundle_id}/targets
```

Results are ordered newest first by `created_at`. The list covers only channels and workspaces that the organization owns. A Bundle Target is the API's representation of one attachment, and a Bundle attached to anything the organization does not own has no Bundle Target for that attachment.